About 10 to 20 seconds is how long `claude mcp add` or `claude mcp remove` waits when other running Claude Code processes keep `~/.claude.json` locked. After that, the command stops and the change isn't written. To wait longer, repeat the same command with a millisecond value set in the environment, for example `60000` for as much as a minute. The variable, which Claude Code reads from v2.1.318 onward, is set like this:

```bash
CLAUDE_CODE_CONFIG_LOCK_WAIT_MS=60000
```